**Descript in the Claude Marketplace: An Overview**

Descript appears in the Claude marketplace as a plugin, at claude.com/marketplace/plugins/descript, where an "Add to Claude" button accompanies the entry. Its one-line summary reads "Transcribe, edit, clean up, and clip videos and podcasts," and the listing describes Descript as a video and podcast editor that the user directs from Claude.

Work begins with material and a request. The material can be a file, a link, or something in the user's Descript drive. The request is a description of the result the user wants. The listing offers three illustrations: cleaning up a podcast episode, cutting an interview down to its best moments, and turning a webinar into short social clips for TikTok, Instagram, or YouTube.

The edits themselves are made by Underlord, which is Descript's AI editor. Underlord makes each edit inside a Descript project, and the user can open that project and finish the work by hand. The division of labor is therefore that the user gives directions in Claude, Underlord carries out the edit, and the user can take over afterward in Descript.

Transcripts matter to two of the listed features. The first is editing video by transcript, in which the user asks Claude to cut a section according to what was said in it, to trim an intro, or to remove a retake. The second is search and summary: the plugin can find recordings in the Descript drive, summarize what was said in them, and draft show notes from the transcript.